Wei has rewritten his request to Claude Cowork five times, swapping adjectives and reordering sentences, and the spec for his onboarding project still feels thin. His folder holds no template and no example, and he rushed through Cowork's interview questions with one-word replies.

The wording is the wrong place to spend effort. What Claude Cowork returns for a PRD (product requirements document) is mostly determined by what goes in. Three inputs move the draft further than any rewording of the prompt: a real template, one PRD the user likes, and honest interview answers. Wei should invest there first. He drags his organization's template and a recent PRD with the right depth into the folder that Cowork reads from, names both files in the prompt, asks to be interviewed first, and answers honestly about the problem, users, constraints, and success measures.